# Worked example: growing a warehouse assistant from one prompt to a Rust service

A logistics team builds an assistant on Claude Opus 5.6 in three stages.

**Stage 1: try the prompt.** The `ant` CLI sends a Messages API request with `ant messages create` and three flags for model, token count and message:

```bash
ant messages create \
  --model claude-opus-5-6 \
  --max-tokens 1024 \
  --message '{role: user, content: "Draft a packing checklist"}'
```

**Stage 2: move to Rust.** The team accepts that the Rust SDK is in beta, then runs `cargo add anthropic` and `cargo add tokio --features macros,rt-multi-thread`.

```rust
use anthropic::{
    Client,
    types::messages::{MessageCreateParams, MessageParam, Model},
};

#[tokio::main]
async fn main() -> anthropic::Result<()> {
    let client = Client::from_env()?;
    let params = MessageCreateParams::builder()
        .model(Model::ClaudeOpus5_6)
        .max_tokens(1024)
        .messages([MessageParam::user("Draft a packing checklist")])
        .build();
    let message = client.messages().create(params).await?;
    println!("{}", message.text());
    Ok(())
}
```

Each flag has become a builder method, and `message.text()` yields the reply.

**Stage 3: plan features.** Stock lookups become custom tools: Claude requests the call, and the team's service executes it and returns what it found. A shipping carrier offers tools on a remote MCP server, so the team picks the MCP connector, which lets Claude call them with no MCP client on the team's side.

Two more features shape the replies. Checklists feed a handheld scanner app, so structured outputs will hold each response to a JSON schema written by the team. Effort will decide how many tokens Claude spends per response, balancing thoroughness against token efficiency.